Writing test cases for a prompt by hand is not the only option for developers building on the Claude API. Claude can generate them automatically, and the place to do that is the Developer Console. Anthropic added automatic test case generation for prompts to the Developer Console on July 9, 2024.